# A conversation about adopting Inference hooks

*A security lead and a platform engineer discuss whether to add a policy check in front of Claude.*

**Engineer:** My worry is the laptops. I don't want to push another agent to every device.

**Security lead:** You wouldn't have to. Inference hooks run on Anthropic's side. A governed request leaves the client, gets checked, and only then reaches the model. User devices need no installation or deployment, and every governed request is treated the same way, whichever of our Claude products it came from.

**Engineer:** Does that include uploads?

**Security lead:** Partly. File checks are in beta. They execute on Anthropic's servers as well, but only some uploads on claude.ai are covered.

**Engineer:** Who makes the allow or deny decision?

**Security lead:** An AI security server, which is an HTTPS service. Either we operate it or our security vendor does. Developers build the part that evaluates each request, and my team uses the feature to enforce data policies inline.

**Engineer:** An HTTPS endpoint can be called by anyone who finds it. How would the server know the caller is Anthropic?

**Security lead:** Through signatures that follow the Standard Webhooks specification. One condition matters: signing starts once the organization generates its signing secret, so that step has to happen before the server can verify anything.

**Engineer:** Can I set it up this afternoon?

**Security lead:** Only if you're an Owner or the Primary owner. Configuration requires the `organization:manage` permission in claude.ai, and no other role holds it. We do meet the other requirement, since the feature is limited to Claude Enterprise organizations and we are one.